**Give me a rule of thumb. Bedrock or Claude Platform on AWS?**

Decide by what you need most. Claude Platform on AWS fits when you want AWS-native IAM access control and AWS billing together with full Anthropic API parity. Amazon Bedrock fits when you want Bedrock's own ecosystem.

The two are separate offerings that coexist. Claude Platform on AWS is operated by Anthropic, matches the first-party Claude API on the same day (with some per-feature exceptions), and uses bare model IDs such as `claude-opus-5-6`. Bedrock is operated by AWS as a partner, follows varying release schedules, offers a feature subset, and uses `anthropic.`-prefixed model IDs.